**Getting events into the company's Kafka**

A platform engineer named Ingrid runs her organization's Kafka cluster and wants agent triggers from Model Context Protocol (MCP) servers to flow through it for high availability. She looks for a Kafka option in the subscription request.

There is none. The MCP Events Extension (SEP-3415, created 2026-10-05, status Final) defines no bindings for message queue systems such as SQS, MQTT, Kafka or Pub/Sub. The recommended arrangement uses an intermediary:

1. Deploy an MCP proxy that receives events through one of the extension's delivery modes: poll (`events/poll`), push (`events/stream`) or webhook (`events/subscribe`).
2. Have the proxy write those events to the organization's queue infrastructure.
3. Have the client read from the queue with the queue's native client.

This keeps the protocol transport-agnostic while allowing any intermediary, so the same layout works for SQS or Pub/Sub.